**Design note: what a cost dashboard for a Claude API agent should show**

**Decision.** The headline metric is dollars per run. Cache read share, the percentage of prompt tokens read from the prompt cache, appears as a secondary panel.

**Computing dollars.** The dashboard follows the method Anthropic used for its input trimming and context lifecycle measurement on Claude Sonnet 5 (August 19, 2026): take token counts from each response's usage fields, apply list prices, and average three runs. For Claude Sonnet 5 that measurement priced cache writes at $2.50 USD and cache reads at $0.20 USD per million tokens. Prices are stored per model, because the cache read price is not the same across models. The dashboard also records the thinking setting. Anthropic's requests sent none, and about 3 in 10 responses thought anyway under the model's default.

**Why share is secondary.** In Anthropic's long triage runs, two context levers each produced an 85% share. The prune, which rewrites long search results, cost 39% less than no lever. Context editing, which clears tokens from the prompt, cost 4% more. A share-only view would have ranked them equal. The panel should also split by request position: with the prune, the share was 89% on the first request after a task boundary and 81% elsewhere.

**Baselines to display.** Each saving needs a named starting point. Anthropic's 20-issue job cost $3.36 USD a run uncached, $0.57 USD with caching only, and $0.42 USD after adding image resizing and tool search, for 88% in total (87.5% unrounded). On the long variant, the same input trimming moved the cached cost from $1.38 to $1.09 USD, a 21% cut.